**Auto mode classifier defaults on Bedrock, Vertex AI and Foundry**

The auto mode classifier in Claude Code had its defaults aligned across setups in version 2.1.236, released on August 19, 2026. On Bedrock, Vertex AI and Foundry, and also when telemetry is disabled, the classifier began using the same defaults that it uses on the Claude API. Those shared defaults included severity-scored classification.